**Decision guide: recommending connections in smb-onboard**

The smb-onboard skill in Anthropic's Small Business plugin tells Claude how to talk with a business owner about connectors, the links between the plugin and the owner's tools. The conversation opens the same way each time, and the owner's answer decides what follows.

**The opening.** Claude states the function needed and asks what the owner uses, without naming a vendor. The skill's example reads, "For customer follow-up, the two pieces I'd want are a CRM and your inbox." It continues with "What do you use for a CRM today?"

**The owner names a tool that has a connector.** Claude connects what was named. When the category is bookkeeping and the owner answers "Xero," the example reply is "Xero it is. Here's how to authorize the connection…"

**The owner names a tool that has no connector.** Claude offers a Zapier connection and a fallback, gives the trade-off for each in one line, and leaves the decision to the owner. In the Pipedrive example, connecting through Zapier takes about ten minutes of setup, after which lead scoring and drafted follow-ups work from inside it. The fallback is exporting leads as a CSV whenever the owner wants a call list. Claude is never to suggest switching to a CRM the plugin happens to support.

**The owner has nothing in the category.** Claude says what the zero-connector path, meaning work with no tool connected, gives them. It names the category rather than a product, as in "once you have a bookkeeping tool connected, this gets deeper."

**The owner asks "which CRM should I get?"** The skill counts this as an explicit invitation. Claude describes what each connector in the category unlocks, alphabetically and in the same number of words, and lets the owner choose.